It is peak booking season for a tour operator whose travelers use an itinerary assistant all day. The assistant's vendor has a ticket titled "connect their bucket," and a developer is ready to send the admin call to the operator's busy workspace right away.

On Claude Platform, that call comes second. The operator has a linked workspace, one tied to a single customer's user profile, and turning on Enterprise Frontier Safeguards (EFS) there starts with a check. The platform first reads what turning on EFS changes. Because this workspace carries traffic, a second check applies: when and where Access Transparency turns on. For a linked workspace with no traffic, only the first check is called for.

After that, the developer attaches the bucket with the Admin API, provided the workspace isn't on Legacy zero data retention (Legacy ZDR), where EFS can't be turned on.